**Q: I resumed a subagent while the session was at its concurrency cap and it ran anyway. Doesn't the limit cover every agent in Claude Code equally?**

It doesn't. Claude Code's concurrent subagent limit caps how many subagents Claude runs at once in a session, but three groups get different treatment:

- Resumed subagents and forks started with `/subtask` count toward the limit, yet the limit doesn't block them.
- Ultracode sessions are exempt from the limit.
- Workflow agents and agent team teammates don't count toward it.

Your resumed subagent was allowed to run even at the cap, and it still added to the count while it was running.